A newsroom developer has a custom tool in the Claude Messages API that receives long article drafts as input. He wants the draft to arrive piece by piece as it is generated, while a second tool should never behave that way.

The optional `eager_input_streaming` field on a custom `Tool` has three states. When true, tool input parameters are streamed incrementally as they are generated, and types are inferred on the fly rather than buffering the full JSON output. When false, streaming is disabled for that tool even if the fine-grained-tool-streaming beta is active. When null, which is the default, the behavior is based on the beta headers. He sets true on the draft tool and false on the second one.

```json
{
  "name": "save_draft",
  "input_schema": {
    "type": "object",
    "properties": {"body": {"type": "string"}}
  },
  "eager_input_streaming": true
}
```